**Two kinds of ID in the Claude Enterprise Spend Limits API**

The Spend Limits API, available to Claude Enterprise organizations and not to Claude Console organizations, works with two resources. Their example IDs look different: a configured spend limit has an ID like `spl_01RsTuVwXyZaBcDeFgHiJk`, and a member's request for a higher limit has one like `slir_01AbCdEfGhIjKlMnOpQrSt`.

A spend limit ID reaches you in a member's `spend_limit_id` field or in the response to `POST /v1/organizations/spend_limits`. That response is an object with `type: "spend_limit"` plus `id`, `created_at`, `updated_at`, `scope`, `amount`, `currency` (such as `"USD"`) and `period` (`"monthly"`).

To look at the configured row behind such an ID, call `GET /v1/organizations/spend_limits/{spend_limit_id}`. To look at one increase request, call `GET /v1/organizations/spend_limit_increase_requests/{id}`. Each lookup needs an Enterprise Admin API key with `read:spend_limits`. In the Python SDK:

```python
import anthropic

client = anthropic.Anthropic()

limit = client.beta.organization.spend_limits.retrieve("spl_01RsTuVwXyZaBcDeFgHiJk")
print(limit.id, limit.amount or "none")

request = client.beta.organization.spend_limits.increase_requests.retrieve(
    "slir_01AbCdEfGhIjKlMnOpQrSt"
)
print(request.id, request.status)
```

A `null` `amount` on a configured row says only that no number is set. The member's row from `GET /v1/organizations/spend_limits/effective` tells unlimited apart from included-usage-only.

The spend limit ID is also what deletion takes. `DELETE /v1/organizations/spend_limits/{spend_limit_id}`, which needs `write:spend_limits`, removes a per-user override, meaning a limit set for one specific member. That member then drops back to whichever seat-tier, group or organization default they inherit. An ID that points to one of those inherited rows cannot be deleted through this endpoint.

```python
client.beta.organization.spend_limits.delete("spl_01RsTuVwXyZaBcDeFgHiJk")
```